Claude Opus 5.6 and Claude Opus 5.5 are covered by one shared set of Claude API rate limits, measured in requests (RPM), input tokens (ITPM) and output tokens (OTPM) per minute:

| Usage tier | RPM | ITPM | OTPM |
| --- | --- | --- | --- |
| Start | 4,000 | 2,000,000 | 400,000 |
| Build | 10,000 | 5,000,000 | 1,000,000 |
| Scale | 13,000 | 10,000,000 | 2,000,000 |

The same figures appear twice more as independent sets: once for Claude Sonnet 5.6 and Sonnet 5.5 together, and once for Claude Haiku 5.5 alone.